**Fixing `PowerShell started no program` for scripts and variable paths**

The Claude Code hook error `PowerShell started no program` means PowerShell printed a quoted `command` instead of running it. If the target is a `.ps1`, `.cmd`, or `.bat` file, or a `.exe` whose path contains a variable, set `"shell": "powershell"` and place the `&` operator before the quoted path. Environment variables take the form `$env:CLAUDE_PROJECT_DIR`, while `$HOME` stays as written.

```json
{
  "type": "command",
  "shell": "powershell",
  "command": "& \"$env:CLAUDE_PROJECT_DIR\\.claude\\hooks\\check.ps1\""
}
```